`client.organization.users.list(email=...)` turns an email address into a Claude Enterprise member record with the Anthropic Python SDK. Iterate over the result and read `id`, `email` and `role` from each item. The Admin API compares addresses without regard to case and accepts common variants of the same address, which is why `jane+hiring@example.com` matches `jane@example.com`. The Admin API key in `ANTHROPIC_API_KEY` needs `read:members`.

```python
import anthropic

client = anthropic.Anthropic()

users = client.organization.users.list(email="jane@example.com")

for user in users:
    print(f"{user.id}: {user.email} ({user.role})")
```